Priya runs a small team whose Claude-powered agent gives good answers but feels sluggish. She has already cut spend as far as she wants and now needs a method for speeding it up without guessing which setting to touch.

The Claude Cookbook notebook "Latency Optimization on the Claude API", published on November 2, 2026, is built for her problem. It shows how to find the fastest agent configuration that still meets an accuracy bar, by testing each of the Claude API's latency levers on a real eval. Optimizing an LLM workload means balancing quality, cost, and latency. Most Claude cookbooks cover output quality, and the separate cost optimization cookbook covers spend. This notebook takes on the third dimension, speed, so Priya can use it alongside the cost one.